**Q: Am I right that the Vanguard connector for Claude is about Vanguard's model portfolios?**

A: That's right, and it reaches a little further. In Claude for Financial Advisors, Anthropic's suite of connectors and workflow skills for advisors, the Vanguard connector brings information on Vanguard's model portfolios and its advisor investment solutions into Claude. Connectors are what let Claude access the custodians, asset managers and wealth technology providers that advisors use. The purpose of this one is to let advisors draw on Vanguard's research, portfolio construction and asset allocation expertise when they are making decisions for clients.